**Claude Opus 5.5 rejects my attempts to force a specific tool call. Does upgrading to Claude Fable 5.2 lift that? And will I have to switch thinking on?**

Neither changes. Forced tool choice returns a 400 error on Claude Fable 5.2 exactly as it does on Claude Opus 5.5, so keep whatever approach you built to avoid it. Thinking needs no switch, because both models always think adaptively. On Claude Fable 5.2 that means the model determines when and how much to think, while the `effort` parameter controls how deeply. The two models also share the same Messages API and tool use patterns, so the thinking and tool choice parts of your Claude Opus 5.5 requests carry over as they are.